**Q: html-plan: how do I mark a line as new, gone or modified?**

Use the first character of the line. The line-based blocks of the html-plan plugin, from the anthropics/claude-plugins-community repository, share one convention:

- `+` means added or proposed.
- `-` means removed.
- `~` means changed.

These three rows from a `doc-calls` block, which shows what changes as a call tree, use all three marks. `<Composer/>` is changed, `SendLaterMenu` is added and `legacyQueue(message)` is removed.

```
~ <Composer/>                  @ web/src/composer/Composer.tsx:41
+   <**SendLaterMenu**/>       @ web/src/composer/SendLaterMenu.tsx:12
-   legacyQueue(message)       @ web/src/composer/queue.ts:30   -- no longer used
```

Individual blocks can narrow the convention. In a `doc-machine` state diagram, for example, `+` and `-` work on arrows only.